`${CLAUDE_SKILL_DIR}` stands for a custom skill's folder in the text of `SKILL.md`, and it is how a bundled script's path is written there. Claude Code and Cowork replace it with the skill's folder when the skill loads. It is a placeholder in the skill text and not an environment variable. In chat on claude.ai, the path should also stay readable relative to `SKILL.md`, such as `scripts/render.py`.

```text
python3 ${CLAUDE_SKILL_DIR}/scripts/render.py
```